Claude Tag, Anthropic's product that adds Claude to a team channel as @Claude, can serve as the first responder in an IT help channel. It gives every request its first response from the connected IT knowledge base. That response takes one of two forms: an answer drawn from the team's policies, or a question back to the requester about a detail they left out. Most requests in an internal help channel need one of these two things before anything else.